An IT administrator rolled out a managed hook, a hook set centrally for the organization's Claude Code installs, that records a line for each automated run. Some scripted runs finished normally yet left no record, and he could not tell whether the hook had failed.

Claude Code 2.1.348 (December 15, 2026) added a warning for this case. When `claude -p`, the non-interactive mode, continues although a managed hook couldn't run, timed out or returned invalid JSON, it prints a warning on stderr.

He should keep stderr from his scripted runs rather than discarding it, and look there for the warning. The warning reports that the run went on despite the hook's failure. Windows has a limit: there the warning appears only with text output in a terminal, so he can't count on it for other Windows runs.